**Pointing `/login` at a Claude apps gateway without managed settings**

On a machine with no managed settings, a Claude Code user can arrange for `/login` to open directly on their Claude apps gateway by editing their own user settings. The release that enabled this was 2.1.295, published on October 8, 2026. Two keys are involved: `forceLoginMethod`, set to the value `"gateway"`, and `forceLoginGatewayUrl`, which identifies the gateway that the login should open on.